Priya is the only Owner handling plugin approvals at an engineering consultancy on Claude Enterprise. She built a plugin herself, submitted it for the organization's library, and then discovered she couldn't approve it.

That is intended: a reviewer can't review a request they submitted themselves. When **Publishing** is set to **Requires review**, members' requests to publish a plugin wait under **Requests** in **Organization settings**, and someone other than the submitter must decide on them.

Approving or denying requires being an Owner or Primary Owner. On Enterprise, a member whose custom role includes managing the organization's libraries can review requests too, a permission set in the **Libraries** row at **Organization settings > Roles**. Priya can ask another Owner or the Primary Owner to open **Requests**, or have a colleague with such a custom role handle it. On a Team plan, only Owners and Primary Owners review.